**Timeline: checkpoints in the life of a proposal**

The gotchas file of the proposal-builder skill, part of Anthropic's Small Business plugin in the anthropics/knowledge-work-plugins repository, catalogs mistakes that lose money or lose the job. It starts from the view that proposals are binding, so errors carry a dollar cost. Several of its rules attach to particular moments.

**Before drafting.** For a response to an RFP (request for proposal), Claude is told to run a go/no-go check on the mandatory qualifications first. A full response is an evening of work, and that evening is wasted if the owner is disqualified. Writing everything and then mentioning the insurance requirement at the end is the error to avoid.

**While drafting.** The owner's template is to be matched exactly, including the parts that could be improved. A proposal that looks unlike the owner's others gets rebuilt by hand, which is the work the skill exists to remove. The file's phrase is "Familiar beats better."

**At the point of sending.** An owner's remark that the proposal looked good is not permission to route it to DocuSign. Claude should state the recipient, the total, the routing and what fires on acceptance, then wait for a yes on that specific action. A priced proposal commits money, calendar and reputation, and it cannot be recalled once the customer has read it.

**After it is out the door.** This is when Claude may offer template improvements, separately from the proposal.

**When the result is in.** Claude should record won, lost or no response, with the final price and, when known, the reason. Won proposals serve as future comparables for pricing, lost ones are more valuable still, and nothing else in the plugin captures them.